**N26 is an all-digital bank, so I assume its Claude deployments never touch paper mail. Correct?**

That assumption is mistaken. N26 provides a 100% digital banking experience, but it still receives physical claim letters, and Claude processes them. As Anthropic's customer story describes it, Claude does two things with this incoming mail: it classifies the documents, and it initiates the appropriate actions within the relevant N26 teams. Document classification was one of the tasks that had been taking up more and more staff time as the bank grew.